**Porting an app that uses handoffs**

A developer whose Python app relies on handoffs in the OpenAI Agents SDK needs a matching construct after moving to the Claude Agent SDK. The single `handoffs=[...]` list turns into a combination there. One part is `AgentDefinition`, the object that holds a subagent's name, and the other part is the Agent tool.